A developer runs an internal dashboard where staff launch long agent jobs. When someone clicks "Stop" or the server shuts down, the job has to end outright. His current approach just ignores further output while the work carries on.

The Claude Agent SDK for TypeScript has a method for this. Version 0.2.15 added `close()` to the Query interface, for forcefully terminating running queries. He keeps a reference to each running Query object and calls `close()` on it from the Stop handler and from his shutdown routine. The termination is forceful, so he uses it where the job is meant to be cut off.

Version 0.2.15 also added notification hook support, so an app that wants either `close()` or notification hooks needs that version or a later one.